"Summarize these test results" says what to do but not what the summary is for. Adding that it belongs to a release review, that a team lead will read it, and that it should support a decision to ship gives Claude Fable 5 something to connect with relevant information, so it need not guess the purpose. Results tend to improve with such context, particularly in long-running agents pulling from several workstreams. The prompting pattern is summed up as giving the reason, not only the request.